**Required and optional metadata on an MCP request**

Two keys are mandatory in the `_meta` field of a request under the Model Context Protocol (MCP) 2026-07-28: `"io.modelcontextprotocol/protocolVersion"` and `"io.modelcontextprotocol/clientCapabilities"`. Three more are defined as optional, namely `progressToken`, `"io.modelcontextprotocol/clientInfo"` and `"io.modelcontextprotocol/logLevel"`, the last of which is deprecated. The type that lists all five builds on `MetaObject` and is named `RequestMetaObject`. Request params whose `_meta` has only the required keys look like this:

```json
{
  "_meta": {
    "io.modelcontextprotocol/protocolVersion": "2026-07-28",
    "io.modelcontextprotocol/clientCapabilities": {}
  }
}
```